A logistics company's engineers have built a local tool around their own dispatch process. Nothing like it appears in the public list of Claude Desktop add-ons, and the company's account owner wants staff to use it.

Custom desktop extension uploads cover this case. They let Team and Enterprise organizations use organization-specific workflows that aren't available in the public directory. A desktop extension is a local MCP (Model Context Protocol) server packaged as a .mcpb file. Once the engineers have created it, an Owner or Primary Owner opens Claude Desktop, goes to Settings > Extensions, and clicks "Advanced settings" to reach the Extension Developer section. There they click "Install Extension…", select the .mcpb file, and follow the prompts to install and configure it.